Tool definitions gathered from several plugins may come out in a different sequence on each run, and a JSON serializer may emit the keys of an `input_schema` in varying order. The set of tools is unchanged, yet the Claude API request is no longer the same as the previous one for prompt caching. A fixed tool order and deterministic schema serialization, such as sorted keys, on every turn prevent this. Cache diagnostics reports reordering and unstable serialization under the same type as additions and removals: `tools_changed`.